**Q: Our API returns 403 when an access token has gone bad, but Claude Tag keeps sending the same one. Shouldn't any auth error force a new token?**

Only two responses do. For APIs called through a Claude Tag authorization server connection, Claude drops the cached access token when the API answers:

* `401`, or
* `403` with a `WWW-Authenticate: Bearer` challenge whose error is `invalid_token`.

Claude then exchanges a new token with your authorization server on the next request. A plain `403` doesn't trigger this, which explains what you're seeing, so switch to one of the two responses above for invalid tokens. One exception applies to both: Claude keeps the cached token if it was just issued.